**How to Take a Job from Kickoff to Invoice with Bonsai and Claude**

The Bonsai plugin for Claude organizes client work into six key feature areas: CRM (client records), deals, proposals and contracts, projects, time tracking, and invoices. The last three cover delivering and billing a job, and they can be used in sequence.

**Step 1: Create the project.** Ask Claude something like "Start a $5,000 website project for Acme." A project budget can be set in money, as in that request, or in hours. The projects feature also manages tasks and due dates. Bonsai says this keeps work on schedule and lets you see a budget running out before it does.

**Step 2: Log time as you work.** A request such as "Log 2 hours on the Acme project" records the hours. Time can go against a whole project or against a single task. The time tracking feature also shows which time is still unbilled, meaning hours that have been logged but not yet invoiced.

**Step 3: Pick the invoice type.** The plugin can create three kinds of invoice: one-off, recurring and subscription.

**Step 4: Fill in the invoice.** You can add line items and bill the time you tracked. Bonsai's sample request is "Invoice Acme for 10 hours at $150." In Bonsai's words, "Invoices are ready as soon as the work is done."